**One customer, one account, even after trying a new login**

A longtime customer who tries Sign in with Claude (beta) for the first time arrives with a user identifier, the ID token's `sub`, that your app has never stored. Creating a record immediately could leave them with two accounts. Search your accounts for the same email address first, a step that works only if the sign-in requested the `email` scope. Next, inspect the ID token for a claim that is either `true` or missing. That claim is `email_verified`.